Priya runs engineering for a small payments team. Her review bot searches past cases in one database and writes its verdicts to another, and a nightly copy job keeps the two roughly aligned. Whenever the job slips, the bot's view of the world drifts from what was actually decided.

The Claude Cookbook's fraud-review example for Claude Managed Agents, published June 22, 2026, removes that seam by using one MongoDB Atlas cluster for both directions. Claude Managed Agents runs the agent loop and sandbox on Anthropic's side, while Priya's application owns the data path through `pymongo` in Python. The agent retrieves from the cluster, and everything it does stays durable in that same cluster, so a single engine is both the retrieval store and the system of record on the write side. This application-controlled store is distinct from the memory features that Claude Managed Agents manages natively; the two are complementary.